**Self-hosted Claude Managed Agents, risk detection on. No alert email this week. Broken?**

Possibly, but silence can be normal. Risk detection, the daily Claude review of your agents' sessions, emails you when a check finds new high-risk sessions or pauses an agent. It also needs a mail server connected to your server before it can send alerts.

If you still suspect a fault, the risk detection troubleshooting page covers two problems that fit your case: a check that didn't run, and an email that didn't arrive. It is at https://platform.claude.com/docs/en/managed-agents/self-hosted/risk-detection/troubleshooting. To check now, click **Run check** in your server's console. An empty inbox doesn't prove that your agents behaved, because Claude can miss risky behavior and checks skip very large sessions.